**Q: I'm writing a parser for federated actors in Claude's analytics data. The provider can only be one of the three big clouds, AWS, Azure or GCP, correct?**

There is a fourth option, so a parser limited to those three would be incomplete. In the beta organization Analytics API of the Claude platform, `BetaAnalyticsFederatedActorProvider` is a union type, meaning a value can take any one of several listed shapes. It has four members:

- `BetaAnalyticsFederatedActorAWSProvider`
- `BetaAnalyticsFederatedActorAzureProvider`
- `BetaAnalyticsFederatedActorGCPProvider`
- `BetaAnalyticsFederatedActorOIDCProvider`

The first three match the AWS, Azure and GCP cases you already expected. The OIDC provider type is the one your list left out.